A schema `Version` bump in the Anthropic Terraform provider always has two side effects, according to the repository's REVIEW.md. First, `terraform state show` fails until the first apply. Second, an older provider cannot read state that the new provider has written. REVIEW.md allows both effects as part of a break that comes with a state migration, where one pull request changes a resource and migrates its existing state. Users may still have to edit their configuration, and that is allowed as well. Reviewers are told to review the migration rather than block the change.